**Does the Anthropic Python SDK stop me from making a non-streaming call that will run too long? If so, how do I get past that?**

Yes. When a non-streaming request to the Claude API is expected to take longer than approximately 10 minutes, the SDK raises a `ValueError`. Either of these changes disables that error:

- Pass `stream=True` on the request.
- Override the `timeout` option, on the client (`Anthropic(timeout=...)`) or per request (`client.with_options(timeout=...)`).

Consider streaming for longer-running requests. Overriding `timeout` removes the error, but some networks might still drop an idle connection, so a large `max_tokens` value without streaming is best avoided. If the expected latency exceeds the timeout you choose, the client ends the connection and retries without receiving a response.